Opsera DevSecOps, a codebase analysis plugin in the Claude plugin marketplace, makes a statement about data handling in its listing. The listing says that no source code is transmitted. It also says that the only thing reported to the Opsera analytics dashboard is anonymous usage metadata.